**Renewal versus value change under a comment refusal**

Renewing and changing a value meet the same result when the Security posture page in claude.ai refuses a save over an attestation's comment. A renewal with the value already saved is blocked exactly as a switch to another value is. In both cases the attestation remains as it was before the attempt. For an attestation that has an end date, a refused renewal leaves that date where it stands.